# Worked example: a Claude Code subagent that blocks SQL writes

A developer wants a Claude Code subagent to query a database through Bash without running write statements. Removing Bash would remove the queries too. A `PreToolUse` hook fits, because it validates each operation before it executes and can allow some uses of a tool while blocking others.

The definition runs a script before each Bash tool call:

```yaml
---
name: db-reader
description: Execute read-only database queries
tools: Bash
hooks:
  PreToolUse:
    - matcher: "Bash"
      hooks:
        - type: command
          command: "./scripts/validate-readonly-query.sh"
---
```

Claude Code sends the hook input as JSON on stdin. Exit code 2 blocks the call, and the script exits 0 otherwise:

```bash
#!/bin/bash
INPUT=$(cat)

COMMAND=$(echo "$INPUT" | jq -er '.tool_input.command // ""') || { echo "Blocked: can't read hook input" >&2; exit 2; }

if echo "$COMMAND" | grep -iE '\b(INSERT|UPDATE|DELETE|DROP|CREATE|ALTER|TRUNCATE)\b' > /dev/null; then
  echo "Blocked: Only SELECT queries are allowed" >&2
  exit 2
fi

exit 0
```

On macOS and Linux the developer must mark the file executable. Without this step the hook fails instead of blocking anything:

```bash
chmod +x ./scripts/validate-readonly-query.sh
```

For the test, the developer asks `db-reader` to run an `UPDATE` statement. The script exits with code 2, Claude Code stops the command, and the subagent sees `Blocked: Only SELECT queries are allowed`.

The check catches only commands containing those common write keywords and lets other writes through. For that reason the developer also connects with a read-only database user.